**Finding which edit invalidated earlier reasoning**

On Claude models with preserved thinking, such as Claude Opus 5.5 and Claude Mythos 5.1, rewriting an earlier turn loses the reasoning after the edit or fails the request. Locating the rewrite requires seeing what the application really sent to the Claude API. Take a few ordinary conversations and save all of their requests in the order they went out, keeping the wire JSON intact. Leave each assistant `thinking` block and its `signature`, the value that records the producing conversation and model, untouched. These saved requests are the request-body captures that the diagnosis starts from.